**I want a $20 ceiling on a Claude Managed Agents session, so I enter 20 as the budget amount?**

No, that would be a 20-cent cap. The amount of a budget in Claude Managed Agents (beta) is expressed in cents: "500" means $5, and your $20 ceiling is "2000".

The setting is `budget` (`Budget` in C# and Go), and it belongs on each session and each deployment. Choose the figure from what you expect a run to cost, so the cap stays close to normal spending. It also helps to set up a webhook alert for the moment a session reaches its budget, so that you find out when the cap is hit.